**Finding the starting point of Anthropic's Java client**

Marta audits dependencies for a logistics company and must record when each library first appeared and when it left its earliest preview numbering. One backend service calls Claude from Java.

The library in question is the Anthropic Java SDK, kept in the `anthropics/anthropic-sdk-java` repository. Its history began with the initial commit in version 0.1.0-alpha.1 on 2024-12-09. A run of alpha versions followed, ending with 0.1.0-alpha.10 on 2025-01-29. Version 0.1.0 was released on 2025-01-31. Its listed feature was helpers for discriminated union variants that have one required property. A union is a value that can take one of several forms, and each form is a variant.

Marta enters 2024-12-09 as the first version date and 2025-01-31 as the date of 0.1.0, the first version number without an alpha suffix.